Mateo's team missed a deadline: their Model Context Protocol (MCP) proposal was accepted, but the reference implementation is unfinished. He asks whether the release can slip a week, and whether they must win the vote again. MCP's SEP-3398, accepted on 2026-10-14, settles both questions. The release date does not move for unfinished proposals.

His SEP, MCP's term for a formal proposal, missed finalization at soft freeze, the cutoff 2.5 months before release. It stays Accepted and is tracked for a later release. Deferral by itself calls for no second acceptance vote, but a material redesign in the meantime requires renewed review. Inclusion later still depends on readiness and on that cycle's scope. A colleague's proposal that was still awaiting a decision keeps its existing status and goes back to the review queue.